Setting `inference.metadata.user_id` on a self-hosted Claude Managed Agents server puts an identifier that you choose into the request-body field `metadata.user_id`, in place of the label `cma-server`. The setting matters only where the server sends that field: calls to the Claude API, to Microsoft Foundry, and to a model gateway that accepts the same requests as the Claude API.